**Someone told me only Compliance Access Keys can read the Activity Feed. True?**

Not quite. The Claude Compliance API Activity Feed accepts two kinds of key: a Compliance Access Key or an Admin API key. The requirement is the scope, meaning the permission attached to the key. Whichever type you use must carry `read:compliance_activities`.

So check the scope, not just the key type. An Admin API key with `read:compliance_activities` qualifies, and a key of either type without it doesn't meet the requirement. The key is sent in the `x-api-key` header on requests to `https://api.anthropic.com/v1/compliance/activities`, and the Compliance API has to be enabled for your organization.